Installers at a solar company type site-visit notes, and a quoting tool needs roof pitch and panel count as fields. The company has yet to decide where it will buy access to Claude, so the developer wonders whether to hand-write a parser that would survive any choice.

Structured outputs make Claude's response follow a JSON schema sent with the request, and the feature has stable status on seven platforms:

- Claude API
- Claude Platform on AWS
- Amazon Bedrock
- Amazon Bedrock (bedrock-runtime)
- Claude Models on Google Cloud (Anthropic managed)
- Claude Models on Google Cloud (Google managed)
- Microsoft Foundry

If the company picks any of these, the quoting tool can rely on a schema for its fields. The model must also support the feature; `claude-opus-5-6` and `claude-sonnet-5-6` are two that do.